# Four Places Claude Appears at Bubble, Compared

The Claude case study on Bubble, a no-code AI app development platform, reports results from four distinct uses of Claude. They differ in who does the work and in how the outcome was measured.

| Use | Who uses it | Reported outcome |
|---|---|---|
| AI app generator | Bubble users creating full working apps from prompts | The first-week activation rate and first-month retention doubled after launch. |
| AI editing agent | Bubble users requesting edits | Satisfaction rose about 30%, and positive feedback went from roughly 70% to 90%. |
| Claude Code | The majority of Bubble's engineers | Backlog items shipped, and onboarding became meaningfully faster. |
| Claude API integrations | Builders and agency partners | Integrations trended upward over the prior year, with Q1 2026 the strongest quarter to date. |

The first two rows use different baselines. The doubling followed the launch of the app generator, which came after an earlier page generator. The satisfaction gain is measured against Bubble's previous model provider, and the case study credits latency improvements along with better component and UI generation quality.

The third row concerns Bubble's own staff. All new hires start on Claude Code on day one, and the faster ramp-up on an unfamiliar codebase applies to contractors as well as new engineers. One shipped item involved the editor's Notes panel and style variables subtab, where Claude Code was used for a frontend move from jQuery to SolidJS and for new designs. That migration had earlier not been worth the effort.

The fourth row reaches outside the company. Builders were shipping chatbots, content generation tools and document analysis workflows powered by Claude, and agency partners were building Claude-powered templates and plugins that other Bubble users could deploy.